# What `vendor-ai-review` Handles and What It Hands Off

The `vendor-ai-review` skill sits in the `ai-governance-legal` plugin of Anthropic's claude-for-legal repository and is invoked like this:

```
/ai-governance-legal:vendor-ai-review openai-enterprise-agreement.pdf
```

Its scope has stated limits, and each limit comes with a destination.

| Matter | The skill's role | Where it goes |
|---|---|---|
| DPA (data protection) provisions of the same agreement | Does not review them | `/privacy-legal:dpa-review`, if that plugin is installed |
| Terms outside the configured fallbacks | Does not decide whether to accept them | The escalation table in `~/.claude/plugins/config/claude-for-legal/ai-governance-legal/CLAUDE.md` |
| Vendor security posture beyond the agreement | Does not evaluate it | The security team |
| The next step after the review | Presents options | The lawyer picks |

The last row refers to how a review ends. Claude is told to close with a next-steps decision tree. Five default branches serve as the starting point: draft the X, escalate, get more facts, watch and wait, and something else. They are not fixed, and the skill calls for customizing them to what the review produced. It states the division of labor this way: "The tree is the output; the lawyer picks."

One condition widens the review instead of narrowing it. When the company is a builder that uses a vendor's model as a foundation, the vendor's terms reach past internal use and also govern what the company can offer its own customers. Because some terms prohibit certain downstream uses, the skill says to compare use restrictions with the product roadmap and not just with today's internal workflows.